**Review Session Changes and Bash edits in VS Code**

Review Session Changes, a Claude Code feature in VS Code, widened its coverage in version 2.1.348 on December 15, 2026. It began to include files that Claude changed through Bash commands while in auto mode or bypass permissions mode. The addition came with a limit: it worked in Git repositories only.